Time and prompt length can each cost a continued Claude turn its cached prompt. On the time side, a response may run long enough for a 5-minute cache to lapse before the continuation is sent. On the length side, the output produced so far may push the most recent cache write beyond the lookback window of prompt caching. Either way the continuation can be billed for a fresh cache write, a cost to expect from resuming requests in the Resumable Messages beta.